An open-source maintainer wants Claude Code to switch to and compare against the main branch without asking each time. He writes one rule and assumes that the star stands for a single word such as `checkout` or `diff`:

```text
Bash(git * main)
```

That assumption is wrong. In a Claude Code `Bash` allow rule, a `*` placed before the rest of the command matches any text, including options inserted at that position, and the match is approved without a prompt. His rule therefore also approves this:

```text
git -c core.fsmonitor=<script> diff main
```

Here `-c` makes git run a program that the command names. Git options such as `-c` and `--exec-path` can run arbitrary commands. He should write the exact value he means, as in `Bash(git checkout main)`, or use `*` only after the subcommand.